On Monday morning, Grace, a junior associate, was told to have a spreadsheet for a company ready by Wednesday, split across several sheets rather than crammed onto one. She wondered whether Claude had a tool aimed at that kind of workbook. The Daloopa plugin in the Claude marketplace includes a skill called build-model, and its listed purpose is to "Build a multi-tab Excel financial model." Multi-tab means the model is spread over several worksheets in one Excel file, which matched what she had been asked for. The plugin describes its skills as powered by Daloopa's institutional-grade data. Grace noted that build-model differs from comp-sheet, another Excel skill in the same plugin, which builds an industry comp sheet instead. For a general financial model, build-model was the skill to pick.